# Upgrade notes: from Claude Fable 5 to Claude Fable 5.1

These notes cover effort, the Messages API value `output_config.effort` that trades thoroughness against token use, for a team that runs a spreadsheet-modelling agent.

**Unchanged: the start.** Both models default to `high`, and both should begin there.

**Unchanged: the meaning of `max_tokens`.** It is a hard limit on total output, which is thinking plus response text.

**Different: the upper steps.** For the most capability-sensitive workloads, the advice for Claude Fable 5 is `xhigh`. Claude Fable 5.1 supports all five levels and steps up to `xhigh` or `max` for the most capability-sensitive agentic and coding work. The advice on the output limit follows suit: make it large at `high` and `xhigh` on Claude Fable 5, and at `high` and above on Claude Fable 5.1.

**Different: the terms for stepping down.** On Claude Fable 5, `medium` or `low` serves routine work. Effort is that model's primary control over intelligence, latency and cost, and its lower settings perform well, often beyond `xhigh` on prior models. A task that finishes but drags on, or a preference for a faster, more interactive style, is reason enough to reduce it. On Claude Fable 5.1, `medium` or `low` serves routine or latency-sensitive work once your evals show that quality holds.

**Useful on Claude Fable 5.1: switching inside a session.** A per-message `output_config` changes the level mid-conversation and preserves the prompt cache, as it also does on Claude Opus 5.5. The agent can build a forecast at `xhigh` and then handle formatting requests at `medium`.

A routine request in Python:

```python
client = anthropic.Anthropic()

response = client.messages.create(
    model="claude-fable-5-1",
    max_tokens=4096,
    messages=[{"role": "user", "content": "Rename these columns to title case: net_rev, unit_cost"}],
    output_config={"effort": "medium"},
)
```